The save keeps failing for an admin configuring a car-wash franchise's internal training-quiz generator. He filled in the first storage field and treated the second as optional.

A workspace with Enterprise Frontier Safeguards (EFS), in beta on Claude Models on Google Cloud (Anthropic managed), has two storage settings on the Claude Console's Data retention page. Select your bucket under **Sealed Safety Data storage**, then select that same bucket under **Safety Case and Transcript storage**. With nothing in the second setting, the save fails.

He should be sure of the bucket before trying again. After a bucket is saved under **Safety Case and Transcript storage**, the setting can't be cleared while the workspace is on EFS, and the bucket's tie to the organization should be treated as permanent.